**Worked example: building a slide deck with the `pptx` skill in Python**

The goal is a three-slide presentation produced by Claude Opus 5.6 through the Messages API. An Agent Skill is a package of task-specific instructions and files that Claude loads when relevant, and `pptx` is one of Anthropic's pre-built skills.

```python
response = client.messages.create(
    model="claude-opus-5-6", max_tokens=16000,
    container={"skills": [{"type": "anthropic", "skill_id": "pptx", "version": "latest"}]},
    tools=[{"type": "code_execution_20260521", "name": "code_execution"}],
    messages=[{"role": "user", "content": "Create a 3-slide presentation on X"}],
)
```

Start with the method. The call is the ordinary `client.messages.create(...)`, and no beta header accompanies it. Managed Agents is a separate surface, so `client.beta.agents`, `sessions` and `environments` play no part here.

Next come two parameters that must appear together on every request using skills. The `skills` list inside `container` determines which skills are present in the execution container; this one selects `pptx` at version `latest`. The `tools` entry turns on code execution, which is how a skill runs inside that container.

The finished `.pptx` file is written inside the container, and the response carries a file ID for each generated file. Hand that ID to the Files API to fetch the deck:

```python
# file_id is the ID carried in the response
deck = client.files.download(file_id)
```

Over raw HTTP, the same download is `GET /v1/files/{id}/content`. A spreadsheet follows the identical flow with `"skill_id": "xlsx"`, ending in the download of an `.xlsx` file.